Unit tests, API mocks, components, bug fixes and documentation are all work that Rakuten's engineers do with one tool, while newcomers to Rakuten's teams turn to Claude to make sense of complex codebases and the architectural decisions behind them. The company did not retrofit its existing processes with AI. According to Anthropic's customer case study, it rebuilt its development workflows around what that tool, Claude Code, can do.